**I can't find a payment-required exception in the Claude C# SDK. Am I missing a namespace?**

There isn't one. For a status lacking its own class, such as 402, catch `Anthropic4xxException` and compare its `StatusCode`. That class covers every 4xx, and `Anthropic5xxException` covers every 5xx. The statuses with dedicated classes, all in `Anthropic.Exceptions`, are:

| Status | Exception |
| --- | --- |
| 400 | `AnthropicBadRequestException` |
| 401 | `AnthropicUnauthorizedException` |
| 403 | `AnthropicForbiddenException` |
| 404 | `AnthropicNotFoundException` |
| 409 | `AnthropicConflictException` |
| 413 | `AnthropicContentTooLargeException` |
| 422 | `AnthropicUnprocessableEntityException` |
| 429 | `AnthropicRateLimitException` |
| 504 | `AnthropicGatewayTimeoutException` |
| 529 | `AnthropicOverloadedException` |

Place any of these above the broader 4xx or 5xx handler.